**Q: What tolerances does month-end-prep use when matching settlements to deposits? I'm guessing they're in US dollars.**

They aren't tied to US dollars. The thresholds are in the business's own currency. In the month-end-prep skill of Anthropic's small-business plugin, each payment processor's settlement deposit is compared with the ledger's bank deposit line. When amount and date agree within 2 days, the deposit is marked as reconciled. A difference under 0.50 is treated as rounding or a fee, so it is noted but not flagged. A difference of 0.50 or more is flagged together with the delta amount, meaning the size of the gap between the two figures.